A project-tracker agent on Claude Fable 5.2 reaches the team's ticket system through the Claude API's MCP connector. While recording requests to investigate lost reasoning, the developer notices the ticket server's token inside each request body and plans to blank it out.

That would interfere with the test. Claude Fable 5.2 has preserved thinking, a check that the system prompt, tools and messages behind each `thinking` block still match, and the connector's tools are part of what it compares. An MCP server's `authorization_token` in a captured body is therefore replayed as the harness, meaning the application code that builds requests, originally sent it.

The safe route is to choose the token before recording. The developer configures the agent with a test-scoped token for the MCP server, captures the conversations, runs the replays, and rotates the token afterwards.